A website-builder platform lets customers request code changes to their themes, and a Claude Opus 5.5 agent makes the edits. To trim spend, the developer plans to pass small chores to the least expensive model in the lineup.

Run a simpler comparison first: lower effort, with no helpers. On Anthropic's internal coding benchmark on Claude Managed Agents, Claude Haiku 5.5 subagents were an alternative to lowering effort, not better than it.

Added to Claude Opus 5.5 at `medium` with a short delegation prompt, the Haiku 5.5 subagents cut cost per attempt by 32%. The pass rate fell by about 4 percentage points (95% interval 1.3 to 7.1). That is about what a mix of `low` and `medium` effort without subagents would give at that cost, so the theme agent's own tasks should be scored both ways.